The console, a webpage served by a self-hosted Claude Managed Agents server, has no dedicated port. It is delivered on whatever address and port the server uses for API requests, which is `127.0.0.1:8400` by default. The server serves it unless you turn it off. Loading the page takes no credential, so anyone able to reach the address can open it. Doing anything inside it is different: the person must first sign in through your identity provider.